Novelists using a drafting app want to watch a chapter take shape and stop early if the tone is off. Claude passes the chapter text to the app's save function, and the developer has been faking a typewriter effect after the whole text lands.

The Claude API offers the real thing through `eager_input_streaming: true`, set on the definition of the user-defined tool in a streamed request. It disables the default buffering of input parameters for that one tool. The first fragment arrives immediately, later ones stream as they are generated, and the fragments are longer.

The cost is that the API stops validating the parameter. The accumulated JSON may be invalid or cut off at `max_tokens`. The app should check the parsed input against the tool's schema before saving, and run the tool only when `stop_reason == "tool_use"`.